Kofi freelances on web projects and has Claude Code running in a client's repository. A colleague recommended some extensions, and he wants to know how they get into his setup.

According to the plugins README in anthropics/claude-code, he has two routes. The first is the `/plugin` command, which installs plugins from marketplaces, the catalogs that list them. The second is configuration: plugins can be set up in the project's own settings file, located at `.claude/settings.json` inside the project.

Plugins are extensions that give Claude Code custom slash commands, specialized agents, hooks and MCP servers. Kofi starts Claude Code in the project by running `claude`, then either types `/plugin` or edits the settings file. For detailed installation and configuration, the README points to https://docs.claude.com/en/docs/claude-code/plugins.